**`response.container` after a first Skills request**

`response.container` is where the Python SDK exposes the `container` object of a Claude Messages API response. A first request that lists Agent Skills and gives no container ID creates a container, and this object reports its `id` along with an `expires_at` timestamp.

```python
response = client.messages.create(
    model="claude-opus-5-6",
    max_tokens=4096,
    container={
        "skills": [{"type": "anthropic", "skill_id": "xlsx", "version": "latest"}]
    },
    messages=[
        {"role": "user", "content": "Create a sample sales dataset and analyze it"}
    ],
    tools=[{"type": "code_execution_20250825", "name": "code_execution"}],
)
container_id = response.container.id
```

Later messages reuse the container by specifying that ID.